**My users stare at a spinner while Claude analyzes their data with the code execution tool. Can the Claude API tell me what's happening as it happens?**

Yes, turn on streaming. Add `"stream": true` to the Messages API request, and the events from the code execution tool (Anthropic's sandboxed container for Bash commands and file operations) reach you as they occur.

```json
{
  "model": "claude-opus-5-6",
  "max_tokens": 4096,
  "stream": true,
  "messages": [{"role": "user", "content": "Compute the first 50 primes"}],
  "tools": [{"type": "code_execution_20250825", "name": "code_execution"}]
}
```

Expect one quiet stretch. After the command text has streamed in, the stream pauses while the command runs, and the result then arrives as one complete block. Your interface can display the command early and show a "running" state during that pause.